Liam is building a packing helper on the Claude API. He has two functions, one for current conditions and one for the days ahead, and he has begun writing keyword rules to decide which one a traveller's question needs.

Those rules are unnecessary with tool use. He declares both functions as tools in the `tools` array, and Claude picks which to use and in what order by matching the prompt to the descriptions. His two tools are:

- `get_weather`: "Get today's current weather for a city."
- `get_forecast`: "Get the weather forecast for the next few days for a city."

Asked "I'm packing for a three-day trip to Denver. What's the weather today and over the next few days?", `claude-sonnet-5` calls `get_weather` and `get_forecast`. It sometimes requests both in the same turn and sometimes one after the other, so Liam's code should handle both patterns and run every call requested.